Reports become easier to follow once Claude Fable 5.2 is told who will read them: a smart person with little context. Anthropic's suggested system prompt wording describes that person directly:

```text
The person reading has not seen your tool calls, your reasoning or the files you opened, and may be switching in from other work.
```

This sentence follows the opening instruction to write for an intelligent but low-context reader in the block headed `# Communicating clearly`, which is meant for final reports and handoffs. Developers adapt the block to their own product and audience. Some use cases also warrant extra lines about length or about details the report should include.